Chidi's infrastructure team already manages Claude Code centrally on its Linux servers. The desktop team later marked a configuration folder read-only, yet Claude's shell commands on those servers can still write to it.

Two sets of settings meet here. In a Claude Desktop SSH remote session, `mode` `ro` on an `allowedWorkspaceFolders` entry gives Claude Code rules that deny edits. On a Linux or macOS host with its own Claude Code managed settings, Claude Code ignores those rules, and the sandbox settings that come with them, unless the host's managed settings set `parentSettingsBehavior` to `"merge"`. Where the rules are ignored, Claude Desktop 18.19841.0 or later applies `mode` to Claude's file tools only. Chidi should set `"merge"` on the servers and check for conflicts, because the host's values still win where the two differ: `sandbox.enabled` set to `false` there leaves shell commands unsandboxed.